A paged service on the fictional e-commerce stack in Anthropic's "Ship Your First Managed Agent" workshop may be suffering from a problem that began elsewhere. When none of the recent deploys matches the incident's timing, the agent looks for whatever moved first. It begins with `db_pool_utilization` for checkout, cart, auth and inventory, and continues to three upstream dependencies: `db-primary`, `db-inventory` and `idp.internal`. This victim check is step 5 of the `incident-triage-runbook` skill in the anthropics/cwc-workshops repository.